Airline crew schedulers work through disruptions with an assistant on Claude Sonnet 5.6. When a storm complicates things, a button swaps the consulted model from Claude Opus 5.6 to Claude Fable 5.2 in the open chat. Pressing it produces a 400.

The pairing is valid; the timing is the problem. Changing the `model` of the Claude API advisor tool (beta) edits `tools`, and so does altering its `caching` or removing it. Such an edit invalidates the thinking blocks already in the history. On Claude Opus 5.6, Claude Sonnet 5.6, Claude Fable 5.2 and Claude Mythos 5.2, the history-editing check is enforced for every account, so the request is rejected.

There is one exception: `thinking.block_binding.prefix_mismatch_behavior` set to `"drop_block"` (beta `thinking-binding-controls-2026-08-01`) on that request and on every later one. The recommended design has the button open a new conversation with the other advisor.